After Fatima updated her editor plugin to Model Context Protocol (MCP) version 2026-07-28, it began throwing an error whenever it asked an older server for its resources. The log shows her parser looking for a field that tells it what kind of result arrived and finding nothing.

That field is `resultType` in `ListResourcesResult`, the result of a `resources/list` request. It indicates the type of the result so the client can determine how to parse the object. Servers implementing version 2026-07-28 MUST include it, but servers on earlier protocol versions don't send it.

The specification places the compatibility duty on the client: on receiving a result without `resultType` from a server implementing an earlier version, the client MUST treat the absent field as `"complete"`. Fatima replaces the error with that default, and listings from older servers parse again.